Hiro is writing a thin HTTP wrapper so that his team's internal dashboard can show the history of their scheduled agents, and he needs to know which Anthropic-specific headers the wrapper should let through. The call in question is `GET /v1/deployment_runs`, the Claude Managed Agents (beta) endpoint that lists the runs produced by deployments. It accepts three optional headers: `anthropic-version` (a string), `anthropic-beta` (an array of beta values) and `anthropic-workspace-id` (a string).

His team uses Claude Platform on AWS, where a request carrying all three looks like this:

```bash
curl https://aws-external-anthropic.$AWS_REGION.api.aws/v1/deployment_runs \
    -H 'anthropic-version: 2026-10-21' \
    -H 'anthropic-beta: managed-agents-2026-04-01' \
    --aws-sigv4 "aws:amz:$AWS_REGION:aws-external-anthropic" \
    --user "$AWS_ACCESS_KEY_ID:$AWS_SECRET_ACCESS_KEY" \
    -H "x-amz-security-token: $AWS_SESSION_TOKEN" \
    -H "anthropic-workspace-id: $ANTHROPIC_AWS_WORKSPACE_ID"
```

The wrapper therefore forwards `anthropic-version`, `anthropic-beta` and `anthropic-workspace-id` alongside the AWS credentials.